**Session types that never sync claude.ai skills**

Bare mode, `--safe-mode` and `CLAUDE_CODE_DISABLE_NONESSENTIAL_TRAFFIC` each keep a Claude Code terminal session from syncing, that is, from downloading the skills enabled for the user's claude.ai account. Two kinds of connection do the same: a Claude apps gateway session, and a session on a third-party provider such as Amazon Bedrock. Setting the `CLAUDE_CODE_SYNC_SKILLS` environment variable doesn't override any of these five cases.